Two colleagues at a research foundation each estimated the same study's odds from identical files, and their percentages did not match. A funding committee meets on Friday, and the program officer wants to know which colleague made a mistake.

A mismatch is expected with the Clinical Trial Forecast skill, from Anthropic's anthropics/life-sciences repository. Its README states that two runs on the same files give different numbers. For a decision that matters, it advises running the skill more than once and comparing the results, which is what the two colleagues have in effect done.

The program officer can set both forecasts side by side for the committee. Each run's closing message is also worth reading, because it lists papers the run wanted and could not find.